Before an authorization server fetches a client_id URL submitted by an MCP (Model Context Protocol) client it does not know, checking both the URL and the IP addresses it resolves to can prevent abuse. Without that check, a malicious client might name a private administration endpoint reachable from the authorization server, causing the server to make a request unrelated to metadata. The name for this threat is Server Side Request Forgery (SSRF). It is listed among the risks of Client ID Metadata Documents in SEP-991, created 2025-07-07 and preserved as a record of the accepted design.